Some Claude Code sessions have Manual mode, config value `default`, as their built-in starting permission mode instead of `auto`. This is true of runs started with `claude -p` and of runs through the Agent SDK. It also holds whenever a settings file turns auto mode off, and a single file is enough. The key that does so is `disableAutoMode`, with the value `"disable"`.